**Create RBAC Group (Claude API)**

Create RBAC Group is a beta Organization endpoint of the Claude API, where RBAC stands for role-based access control. A `POST` to it creates an RBAC Group in the Claude Enterprise tenant. Any group made through the API has the source type `"direct"`, whereas groups provisioned by an identity provider have the source type `"scim"`.

```
POST /v1/organizations/rbac_groups
```